`zoom-oauth` and `zoom-rest-api` are two of the specialized skills in the partner-built Zoom plugin for Claude, found in the anthropics/knowledge-work-plugins repository. After the `zoom-general` skill triages a query, the plugin's reference file "Interview Answer: Routing with zoom-general" assigns them these jobs:

```
Auth/scopes -> zoom-oauth
API operations -> zoom-rest-api
```

The first skill receives authentication and scope questions, and the second receives API operations.